Olivia runs releases for a mobile app and has one absolute rule about which files Claude Code may change. Her idea is to describe the rule in plain English and let a second model approve or reject each action.

Claude Code supports that through a `prompt` or `agent` hook. Hooks run something of yours at fixed points in Claude's loop, such as before a tool call, and these two types hand the decision to another model. Because a model is deciding, a `prompt` or `agent` hook isn't deterministic, so it can't guarantee her rule.

To enforce a rule, Olivia should use one of the other three hook types: `command`, which runs a shell command, `http`, which sends a POST to an HTTP endpoint, or `mcp_tool`, which calls a tool on one of her MCP servers. A `command` hook on `PreToolUse` that exits with code 2 for the protected paths blocks those edits.